A fintech app's nightly agent patches failing builds using Claude Opus 5.5. The bill is higher than planned, and the developer could accept somewhat fewer successful fixes in return for spending much less on each try.

Effort is the Claude Platform setting that trades intelligence for cost within a single model, so no second model is needed. On Anthropic's internal coding benchmark, 134 repository tasks on Claude Managed Agents, Claude Opus 5.5 alone at `medium`, its default, passed 72.1% of attempts at $4.78 USD each. At `low` it passed 63.0% at $1.84 USD. That is 62% less cost (95% interval 59% to 64%) for 9.1 percentage points fewer passes (5.0 to 13.3).

The developer can set effort to `low` and check whether the pass rate on the app's own builds remains acceptable. The dollar figures are token costs and leave out session runtime.